The Rootly plugin for Claude provides slash commands that act as aliases, or alternative names, for its skills. /action is an alias for retrospective, and /alert is an alias for alert-triage. Both /announce and /brief are aliases for incident-communications, while /cover is an alias for on-call. A further command, /handoff, is described by its own task of preparing a shift or incident commander handoff.